**Q: I maintain a PHP site and a Ruby app, and I went hunting for an Anthropic "vertex" package for each one. What am I supposed to install?**

In these two languages, you install the Anthropic SDK together with a Google auth package. That pair is what Claude Models on Google Cloud (Google managed) calls for.

PHP does it in a single Composer command, and the client class is `Anthropic\Vertex\Client`:

```bash
composer require anthropic-ai/sdk google/auth
```

Ruby uses two Bundler commands, and the client class is `Anthropic::VertexClient`:

```bash
bundle add anthropic
bundle add googleauth
```

Watch the spelling of the auth dependency, since it differs: `google/auth` for PHP and `googleauth` for Ruby. Both clients authenticate with Application Default Credentials.